**Q: My understanding was that self-hosting the sandbox automatically makes Claude Managed Agents zero data retention, and that transcripts vanish once a session is over. True?**

Neither belief is accurate. Claude Managed Agents (beta) is not eligible for zero data retention (ZDR), with one exception: self-hosted Managed Agents under Legacy ZDR. The exception needs both conditions, so self-hosting alone does not qualify.

As for transcripts, Managed Agents sessions are stateful resources. A session's transcript persists until you delete it. If you run an agent that calls custom tools through your self-hosted sandbox worker and you want the transcript gone afterward, you need to delete it yourself.